While testing her company's defenses, a penetration tester renamed a script to `logo.png`, dropped it into a skill, and uploaded the skill to Claude Desktop. The review came back without any mention of the script.

Skill scanning in Claude Desktop on third-party (3P) skips some files because of their file names. Examples are PNG and JPEG images, PDFs, and dependency lock files such as `package-lock.json`. In a skill, the scan doesn't look at what these files contain, so a script saved as `logo.png` is never read. Plugins are handled a little differently: in a plugin, the scan reads an image or a PDF only if the file holds plain text. Uploaded plugins are scanned from Claude Desktop 20.10192.0 onward. For the tester's report, the finding is that the skill's result doesn't cover files skipped by name.